**Q: Quickest way to run the anthropics/commerce-agents entertainment demo, and which ports?**

Use the `run_demo.py` script with the vertical name `entertainment`:

```bash
python scripts/run_demo.py entertainment               # API :8003 + storefront :3003
python scripts/run_demo.py entertainment --merchant     # API :8003 + portal :3103
python scripts/run_demo.py entertainment --all          # both web apps over one API
```

With no flag, the script starts the API on port 8003 and the buyer storefront on port 3003. Adding `--merchant` keeps the API on 8003 but starts the merchant portal on port 3103 in place of the storefront. The `--all` flag brings up both web apps, and they share a single API process. This demo is the ACME Tickets example.